**Q: How many batches does it take to deal with refused requests on Claude Platform? I'm sketching the pipeline diagram.**

Two, counting the original. The pattern in the Claude Platform example "Retrying refused batch requests" begins once the first batch has results. Step one is to go through those results and pick out the requests that were refused. Step two is to put those refused requests into a second batch and direct it to another model. In your diagram, that means a filter after the first batch's results, feeding a follow-up batch that holds the refused requests and names a different model than the first one did.